**Decision guide: does the Cloud SQL PostgreSQL plugin match your task?**

The questions below compare a task with what the Claude plugin marketplace says about the plugin named Cloud SQL PostgreSQL.

1. **Which database is involved?** The plugin's description names one kind, a Cloud SQL for PostgreSQL database. If that is the database you use or plan to use, continue to the next question.

2. **Do you still need to set the database up?** Creating a Cloud SQL for PostgreSQL database is the first of the three activities in the plugin's description.

3. **Do you need to reach the database?** Connecting is the second listed activity.

4. **Is the work about the contents?** The third activity is interacting, and the description applies to both the database and its data.

5. **Are you looking for a plugin with a verification label?** Cloud SQL PostgreSQL is marked "Anthropic verified" in the marketplace.

6. **Do you want to know how often it has been installed?** Its listing reported 2,520 installs at the time this guide was prepared.

When the task is to create, connect to, or interact with a Cloud SQL for PostgreSQL database, it falls within the plugin's stated purpose. The plugin's page on claude.com is https://claude.com/marketplace/plugins/cloud-sql-postgresql.